The Amazon Bedrock console is the starting point for using Claude, Anthropic's family of models, through Amazon Bedrock. A person who wants to begin working with Claude on that platform visits the console as the first step. It is also the place where access to Claude models is requested, so getting started with Claude in Amazon Bedrock and asking for model access both happen there.